**`atlas_doc_format.value` in the Confluence Cloud API**

`atlas_doc_format` is one of the body formats of the Confluence Cloud API, and its `value` field is a nested JSON string, meaning JSON encoded as text inside the outer JSON. It has to be parsed when content is read and stringified when content is written. The confluence-api skill's endpoint reference in Anthropic's claude-tag-plugins repository shows both steps with `jq`, where `$adf` holds the document being written:

```
# read
jq '.body.atlas_doc_format.value | fromjson'

# write
jq -n '{representation:"atlas_doc_format", value: ($adf | tojson)}'
```